**Finding what broke after upgrading to Anthropic Python SDK v1**

Tomás, a research assistant in a linguistics lab, has upgraded the Anthropic Python SDK from `0.x` to v1. His analysis code has few tests, so his method so far is to run each script, wait for a crash, fix that line and start again.

A type checker, a tool that inspects Python code for type errors, gives him a quicker list. With v1 installed, `pyright` or `mypy` flags almost all of the SDK's breaking changes as errors. The output works as a migration checklist, even in a project like his that does not normally run a type checker.

The coverage is almost complete, not total. One case needs a separate look: tracing and HTTP mocking libraries that hook `httpx` keep working but silently stop seeing the SDK's requests until they are pointed at `httpx2`.